**Q: Whenever I ask an AI about my research I get bland, could-be-anyone answers, and I'm tired of re-explaining my project each time. Does the Claude Academy science course cover that?**

Yes, in the section of AI Fluency for Scientists (beta) titled "Give AI the context and goals it needs." It starts from the point that AIs tend to give generic answers unless they have context about your work. The section shows what an AI needs to know to be helpful and how to make that context persist between sessions. You finish it with an AI that already knows your research, your methods and your goals, plus five experiments to try with it.